JPEG, PNG, GIF and WebP are the file formats that Claude vision reads, and each has a media type: `image/jpeg`, `image/png`, `image/gif` and `image/webp`. In a Claude API request with a base64 source, that value goes in the `media_type` key of the `image` block's source. Animation is unsupported, so an animated file counts as a single still picture, its first frame. This Python block declares a PNG whose base64-encoded bytes are in `image1_data`:

```python
{
    "type": "image",
    "source": {
        "type": "base64",
        "media_type": "image/png",
        "data": image1_data,
    },
}
```